# A summing query that overstates Claude usage

Picture a query that takes every span in a Claude API OpenTelemetry trace and totals the tokens it finds. The figure comes out too high, because identical tokens enter the sum more than once. A single request is represented by multiple spans, for example a client span, a server span, and model request spans. The overcount comes from the fact that each request has its token usage on several of its spans.